A Claude-powered travel planner talks with a customer over eight or nine exchanges before proposing an itinerary. The developer has collected sample conversations for testing and is unsure which part of each deserves a score.

When an eval's input is a multi-turn conversation, what gets graded has to be pinned down at the start. There are three options: the final response only, each assistant turn independently, or the trajectory as a whole, meaning the full path of the conversation.

The default is to grade the conversation outcome unless per-turn grading is explicitly wanted. The reason is that a single turn can look fine while resting on an earlier wrong turn. Nobody on the travel team has asked for per-turn scores, so the grader judges whether each conversation ended in a suitable itinerary.